Two engineers at a drone-mapping firm compare failures. One's survey-summary job on an Azure VM logs `AADSTS50001`; the other, calling Microsoft's token service directly, sees `AADSTS500011`. They assume they have separate bugs in their route to Claude.

Both codes accompany the same "resource not found in tenant" error. In Workload Identity Federation with Microsoft Entra ID, a workload requests an Entra token for an audience representing the Claude API, and Entra refuses if that audience is not in the tenant. The code reveals which endpoint answered:

| Code | Returned by |
| --- | --- |
| `AADSTS50001` | The managed identity endpoints |
| `AADSTS500011` | The Entra token endpoint |

The remedy is to register the audience: create one app registration to represent the Claude API, and create its service principal so the audience resolves. Every workload in the tenant can then request tokens for it.